**Security checklist time: what are the gotchas when Google Cloud IAM guards our Claude Managed Agents? I'd like the short list.**

Two things catch teams out. On Claude Models on Google Cloud (Anthropic managed), where Claude Managed Agents is in beta, access is governed by Google Cloud IAM.

The first pitfall is scope. An IAM role isn't tied to a single workspace; it covers every workspace in the Google Cloud project. Vaults (where agent credentials are stored) and workloads with different trust levels therefore belong in separate projects.

The second is shutdown. Taking away Google Cloud access leaves running sessions and scheduled deployments going. Stopping them takes the Managed Agents controls: a `user.interrupt` event for the session, and pausing or archiving for the deployment.